Claude Opus 4.5 (`claude-opus-4-5-20251101`) retires on January 22, 2027 on three Anthropic-operated platforms: the Claude API, Claude Models on Google Cloud (Anthropic managed), and Claude Platform on AWS. Amazon Bedrock and Claude Models on Google Cloud (Google managed) are partner-operated platforms. They set their own retirement schedules, so the model's date and lifecycle status can differ there.